**The array form of `hooks` in a Claude Code plugin's `plugin.json`**

The array form of the `hooks` key lets a Claude Code plugin manifest load a hooks file and declare an inline hook at once. In this manifest, the first element is a file path and the second is an inline `PostToolUse` hook with the matcher `Write|Edit`:

```json
{
  "hooks": [
    "./config/extra-hooks.json",
    {
      "PostToolUse": [
        {
          "matcher": "Write|Edit",
          "hooks": [
            { "type": "command", "command": "\"${CLAUDE_PLUGIN_ROOT}\"/scripts/format.sh" }
          ]
        }
      ]
    }
  ]
}
```

The inline element has no wrapper. The referenced `extra-hooks.json`, being a file, wraps its events in the form `{ "hooks": { "PreToolUse": [ ... ] } }`.